Anyone asking who proposed an idea, when, and how it changed can read the answer from git, because the repository location holding intent files logs author, timestamp and every revision. The product owner's verdict is recorded there too: the merge or the closing review captures whether the idea was accepted or rejected for Stage 2: Design. In Anthropic's AI-native SDLC playbook, this committed `intent.md` proto-spec serves as the Plan stage's governance evidence.